**I know the path for deleting a Managed Agents session on Bedrock, but which host do I send it to?**

Anthropic's example for Delete Session (Amazon Bedrock), a Claude API beta endpoint, uses a regional Bedrock host. The request goes out with the `DELETE` method to this URL:

```
https://bedrock.$AWS_REGION.amazonaws.com/anthropic/v1/sessions/$SESSION_ID
```

Two shell variables fill it in. `$AWS_REGION` places your AWS region in the hostname, between `bedrock.` and `.amazonaws.com`. `$SESSION_ID` supplies the `session_id` path parameter, which is the unique identifier of the session to delete. In curl, the method is set with `-X DELETE`. The session at that URL is deleted permanently.